Clarity and directness are the two key principles for writing the first line of a prompt to Claude. Together they call for simple language that leaves no room for ambiguity about what Claude should do. Clarity covers plain wording and an exact statement of what is wanted, while directness covers the structure of the request, which should be an instruction that begins with an action verb such as "Write" or "Create."